**Two ways out of beta in the Anthropic Terraform provider, compared**

Many resource types in the Anthropic Terraform provider have `beta_` in their names. Versions 0.3.0 and 0.4.0 each let some resources switch to a type without it while keeping the existing resource. Both rely on a Terraform `moved` block, which points from the resource's old address to its new one and needs Terraform 1.8 or later.

| | Telemetry destinations | Skills and RBAC |
|---|---|---|
| Release | 0.3.0 (2026-12-16) | 0.4.0 (2026-12-18) |
| Old types | `anthropic_beta_telemetry_destination` | `anthropic_beta_skill`, `anthropic_beta_rbac_group`, `anthropic_beta_rbac_group_member` |
| New types | `anthropic_telemetry_destination`, added with its data sources | The same names without `beta_` |
| `betas` | Remove it | Remove it from a skill |
| Beta types afterwards | Stays available | Stay available |

The edits are otherwise the same: change the type in the block, change every reference to it, and add the `moved` block.

Each release attaches its own warning. For a telemetry destination, the warning is about omitting the `moved` block, in which case Terraform plans to destroy the destination and create another. For a skill, an RBAC group or an RBAC group member, the warning is about order. The move should be applied before any other change, because until it is applied, a plan that changes or destroys the resource shows values that the configuration marks as sensitive. A resource that holds such a value plans an update that changes nothing.